**When Claude Managed Agents checks access on Google Cloud**

Claude Managed Agents on Claude Models on Google Cloud (Anthropic managed), the Anthropic-run Claude API reached through a Google Cloud project, checks access when a session or a deployment is created. It doesn't check access while the session or deployment runs. If you revoke Google Cloud access from the identity that created a session, such as a user or a service account, the running session keeps running. Stopping it is a separate action that begins with a `user.interrupt` event.